**Briefing: Partner Connectors in Claude for Financial Advisors**

Anthropic's changelog on claude.com carries an entry titled "11 partner connectors for Claude for Financial Advisors." The entry concerns a plugin named Claude for Financial Advisors and a group of eleven connectors that come from partners.

**Where the connectors appear.** According to the changelog, the eleven partner connectors have two placements. They are listed in the Claude connector directory, and they are included in the Claude for Financial Advisors plugin. The count of eleven applies to both placements, because one set of connectors is both listed and included.

**What the connectors cover.** The changelog names five areas for the set:

1. Research
2. Fund data
3. Alternatives
4. Planning
5. Meeting context

Anthropic introduces these five with the words "areas such as," which marks them as examples of the coverage and not as a complete list of it.

**Two numbers to keep apart.** Eleven is the number of partner connectors. Five is the number of subject areas that Anthropic gives as examples of what those eleven connectors cover.